# Briefing: How `/math-proof:siege` Treats Partial Results

`/math-proof:siege`, a skill in the math-proof plugin of the anthropics/claude-plugins-official repository, runs rounds in which a judge poses queries and independent workers answer them. From round ESC_ROUND on, the judge keeps a chain that derives the [GOAL] claim from PROVED ledger entries and one missing statement. Partial results on that statement are recorded, and the skill denies them the status of an answer at two points.

**In what workers are asked.** The Closing rule, which applies while no complete proof or refutation of the goal is in hand, has the judge write a single task file. The file asks for a complete proof of exactly the missing statement or for an explicit counterexample. It carries the statement verbatim, the judge's sketch as an optional suggestion, and the derivation of the [GOAL] from the statement, which lets the worker object if that derivation is flawed. Prior results arrive in full with their proofs, spliced from the answer files by cat or sed, and paraphrase is not allowed. The file must also contain an explicit sentence on coverage: proving the statement for a sub-class of its objects or a sub-range of its parameters does not answer the question. A worker who found only that should still report it.

**In how the judge scores the outcome.** Each summary opens its target section with a progress test covering the last two rounds. Settling a further part of the objects while the hard part stays open makes the missing statement narrower, and the test does not count this as progress. An equivalent reformulation of the statement fails the test as well. Both kinds of result are entered under Standing results, the summary section whose entries are never dropped and around which the final document is built if the goal is not reached.